Two people at a nonprofit, Leon and Femi, both maintain the same volunteer handbook stored as a memory. Leon doesn't want his Terraform run to overwrite an edit that Femi made an hour earlier.

The Anthropic Terraform provider's `anthropic_beta_bedrock_memory` resource, a text document at a path inside a memory store, has an optional `precondition` attribute for this case. It is a condition that the memory must meet for the update to apply. If the condition fails, the request fails with HTTP status 409 instead of changing the memory. If Leon omits `precondition`, the update is unconditional. The condition is expressed through an expected `content_sha256`, the hash of the stored content, so Leon supplies the hash of the version he last read. A 409 then tells him that the stored text no longer matches, and he can read Femi's version first.